**Q: My schema has `nullable` in it and Claude Fable 5.2 never complained. Doesn't that mean the keyword is officially fine?**

Acceptance on that model says little about other models. `nullable` comes from OpenAPI and isn't part of JSON Schema. Claude Mythos Preview and models numbered 5.5 or lower, Claude Fable 5.2 among them, accept most such nonstandard keywords in structured output schemas. Models later than Claude 5.5 return an error for them, so a schema that passes today can fail when you switch to a later model.

Don't rely on these keywords. To allow a missing value, use a standard type array:

```json
{ "type": ["string", "null"] }
```

On the 5.5-and-earlier models, each parameter written this way counts toward the per-request limit of 16 union-type parameters.